With tax season over, Ngozi wants the Claude-made receipt sorter off her computer, but she'd like to keep the underlying work for next year.

Uninstalling suits this. For an artifact installed as an app (a beta feature), she goes to File > Apps in Claude Desktop, selects the app, and selects "Uninstall." On macOS the app moves to the Trash, and on Windows its shortcuts are removed. Uninstalling removes the permissions she allowed and doesn't delete the artifact.

One cleanup step is separate: if she kept the app in the Dock, or pinned it to the taskbar or Start, she has to remove it there too.

Claude also usually offers to uninstall an app when it is opened after its artifact was deleted, taken down, or is no longer shared with the user.